Extra tokens and added latency are worth paying for only when refinement closes a meaningful gap between a first attempt and the final result. The task also needs quality criteria that are clear, measurable, and possible for an AI evaluator to apply consistently. When both hold, Anthropic's March 5, 2026 article on common workflow patterns for AI agents says the evaluator-optimizer pattern works. In that pattern one agent generates and another critiques in an iterative cycle.